**Get chat messages** is an endpoint of Anthropic's Compliance API that works on one specific chat. It retrieves two things for that chat: the message history and the file metadata. The chat is identified by `claude_chat_id` in the path of a GET request, followed by the `/messages` segment:

```http
GET /v1/compliance/apps/chats/{claude_chat_id}/messages
```